# Code review: a gateway URL in a repository's Claude Code settings

**Change under review.** A pull request adds this to the repository's `.claude/settings.json`:

```json
{
  "env": {
    "ANTHROPIC_BASE_URL": "https://gateway.example.com"
  }
}
```

**Comment 1: this file can put sessions on the gateway.** Claude Code accepts `ANTHROPIC_BASE_URL` from a settings file, including one checked into a repository, just as it does from a developer's shell. Merging this points sessions at an LLM gateway, a service that forwards model requests to a provider.

**Comment 2: it affects our dynamic workflows restriction.** We turned dynamic workflows off at claude.ai/admin-settings/claude-code. That choice does not bind sessions whose base URL is an LLM gateway, so developers could run dynamic workflows in them. You can spot such a session with `/status`: its `Organization policy` line says `not fetched with a custom ANTHROPIC_BASE_URL`.

**Comment 3: it does not move billing.** The change supplies a URL and no credential. For a developer with a saved claude.ai login and neither a gateway credential nor company sign-in, requests would pass through the gateway while still authenticating with that login. The subscription's usage limits and billing would continue to apply.

**Comment 4: an admin policy can block these sessions.** If our admins set `allowedProviders` to `["anthropic"]` in a managed settings file or MDM policy, Claude Code v2.1.285 or later will not start a session that uses an LLM gateway, or one that uses a cloud provider such as Amazon Bedrock. Under that policy, this change would cause sessions to be refused.

**Verdict.** Changes requested until the admins confirm which policy applies.